Suppose a Claude-based wine-pairing bot has a small eval whose measurement noise is ±6 points. The team says a 3-point gain would justify shipping a new prompt, and they plan to iterate until they see one.

That plan cannot work as set up. In the `/claude-api hillclimb` workflow, which tunes a Claude app in rounds against a fixed eval, the noise floor is the paired-difference confidence-interval half-width at the current case and rep counts. When it exceeds either the headroom (ceiling minus baseline) or the smallest improvement worth acting on, the loop cannot show a real in-scope win, however good the changes are. Here 6 is larger than 3.

Three remedies are available: more reps, more cases, or a finer-grained metric. The team should apply one before the loop starts, rather than discovering the problem five rounds in.